**Q: How do I get debug logs out of the Zoom Video SDK on Windows, and where do they end up?**

Turn logging on in `ZoomVideoSDKInitParams`, the structure that holds the SDK's initialization parameters. The Video SDK Windows troubleshooting guide in the partner-built Zoom plugin (`anthropics/knowledge-work-plugins`) sets two fields for this: `enableLog` to `true`, and `logFilePrefix` to a prefix for the log files, written as a wide string.

```cpp
ZoomVideoSDKInitParams params;
params.enableLog = true;
params.logFilePrefix = L"zoom_video_sdk";
```

With logging enabled, the SDK writes its logs to `%APPDATA%\ZoomVideoSDK\logs\`, so open that folder when you are debugging.